# Decision guide: which web search to use in Claude Code

WebSearch is the search tool built into Claude Code. Whether you can use it depends on the platform that serves your model.

| Platform | Built-in WebSearch |
| :- | :- |
| Claude API | Available |
| Claude Platform on AWS | Available |
| Claude Models on Google Cloud (Anthropic managed) | Available |
| Microsoft Foundry | Available |
| Google Cloud's Agent Platform | Works with Opus 4, Sonnet 4, Haiku 4.5, and later models |
| Amazon Bedrock | Not available |

**You want the built-in tool and your platform has it.** Control it with a permission rule in your settings. WebSearch rules accept no specifier, so the bare tool name in `allow` or `deny` is the only form:

```json
{
  "permissions": {
    "allow": ["WebSearch"]
  }
}
```

**You prefer another search provider.** Add an MCP server that exposes a search tool. MCP servers are how Claude Code gains custom tools beyond the built-in ones, so this is also the option to look at on Amazon Bedrock, where WebSearch is missing.

**You aren't sure what the session has.** The tool set varies with provider, platform, and settings. Ask Claude in the running session:

```text
What tools do you have access to?
```

The reply is a conversational summary. When you need the exact name of a search tool that an MCP server added, run `/mcp` instead.